**Knowing when an API request is about to start**

A consumer of the Claude Agent SDK for TypeScript message stream can see a signal just before every API request, as long as the `includePartialMessages` option is turned on. The signal is a system status message:

```ts
{type:'system', subtype:'status', status:'requesting'}
```

Release 0.2.108 introduced this behavior by extending the `SDKStatus` type with the value `'requesting'`.